After wiring a premium model behind its chemistry help desk as an on-call expert, a lab-supplies retailer sees a larger invoice and no change in answer quality. The logs contain no calls to the expert model.

Anthropic observed the same pattern with the advisor tool (beta) on the GPQA Diamond benchmark. Claude Haiku 5.5 and Claude Sonnet 5.5 ran as executors at their default efforts, `medium` and `high`, with a Claude Opus 5.5 advisor available. No system prompt asked for consultations, and neither model consulted on any of the 198 questions, in two runs each. Scores stayed within run-to-run noise of each model alone, yet cost per question rose 12% for Claude Haiku 5.5 and 25% for Claude Sonnet 5.5.

The retailer can add a system prompt that asks for consultations and measure the rate again, or drop the advisor.